The pod spec and the Helm history each keep a copy of the forward proxy address given to a Helm-deployed MCP tunnel in Claude Enterprise. Any credentials written into that address would be stored along with it, so leave them out of the `HTTPS_PROXY` value. If the proxy insists on authentication, the preferred fix is made on the proxy itself: a rule that admits the tunnel stack with no credentials.